**Worked example: a plumber's site with the WeInc connector for Claude**

This example follows a plumbing business through the WeInc connector, which makes and publishes websites from a Claude chat.

**The first message.** The owner describes the business in one sentence, taken here from WeInc's own listing:

"Make a website for Rivera Plumbing in Austin, we do drain cleaning from $120, open Mon-Sat 7am-6pm"

WeInc says that within seconds a finished draft is in the owner's WeInc account, showing the services, prices and hours. The same method works for a salon, clinic, school or charity, and for other formats such as a blog, portfolio, landing page, online store, or a wedding or event page with RSVPs.

**Adding bookings.** The owner asks for a booking section, which lists the services and opening hours. Each booking triggers an email to the owner, while the visitor receives a confirmation and a reminder. The section takes no payment, so a customer who books drain cleaning is not charged there.

**Adjusting the site.** If the hours change, the owner updates them by chat. The owner can also add a service, reword a headline, or add a WhatsApp or Call button. An undo point is saved with every change. A bigger design change opens in the WeInc editor, where the request is waiting to be confirmed.

**After publishing.** Asking "any new enquiries?" brings up what visitors wrote in the contact form. Asking "is my site on Google?" shows whether search engines can read the site. The owner can also get a printable QR code that opens it.